Marcus maintains a small command-line library and wants Claude Code to answer in plain terminal text inside that repository. In his other projects he still enjoys getting dashboards as claude.ai links.

Those links are Claude Code artifacts, live web pages published from a session, and they can be disabled per project. Marcus sets the key in the project's `.claude/settings.json` or `.claude/settings.local.json`, which turns artifacts off for sessions that load that file:

```json
{
  "enableArtifact": false
}
```

Two limits apply. Honoring this key in project and local settings requires Claude Code v2.1.242 or later, so earlier versions won't respect it there. The key also works in one direction in these files: `"enableArtifact": true` in either `.claude/settings.json` or `.claude/settings.local.json` doesn't turn artifacts back on.